**Troubleshooting agent (RevenueCat plugin)**

The Troubleshooting agent belongs to the RevenueCat plugin for Claude Code, which manages a RevenueCat in-app purchase backend. It systematically diagnoses subscription and purchase issues. Its checks cover product configuration, entitlement wiring, webhook setup, and platform-specific gotchas such as iOS 18.x StoreKit bugs. A prompt like "my users can't restore purchases on Android" engages the agent.